A paralegal maintaining her team's copy of Anthropic's AI Governance plugin (anthropics/claude-for-legal) notices that a deadline in its list of fast-moving AI laws has already gone by. She is unsure whether to leave it alone. The list, the AI Governance Currency Watch in `references/currency-watch.md`, asks to be updated whenever a date it lists has passed or a rule it lists has changed.

The file gives its reason: "A stale watch list is worse than no watch list — it looks current while being wrong." It also says plainly that it goes stale and was current as of May 2026. So she corrects the entry and, as the file requires with any update to an entry, also changes the last-verified date at the top, which was originally 2026-05-10.